A subagent in a Claude Managed Agents session (beta, Claude API) can need permission to run a built-in tool, and that request is surfaced on the primary thread's stream as a cross-posted `agent.tool_use` event. A client answers with `user.tool_confirmation` or `user.tool_result`, which the server routes by `tool_use_id` alone, with no thread identifier returned by the client. The field that reveals the cross-posting is the optional `session_thread_id`. It exists for information only and stays empty on events that belong to the thread itself.